**Handling authorization and Server Cards from an MCP Inspector script**

Connecting from a Server Card on the command line is a job for the MCP Inspector's CLI client, which takes `--server-card <url>` along with `--card-var <key>=<value>`. The CLI is likewise the sole owner of nine authorization flags. Three mention stored auth (`--use-stored-auth`, `--stored-auth-only`, `--list-stored-auth`), and the rest are `--relogin`, `--no-revoke`, `--wait-for-auth`, `--print-handoff`, `--dpop` and `--oauth-debug`. Neither the web client nor the TUI client has these options.